Choosing between a cloud environment (run by Anthropic) and a self-hosted sandbox (run by you) does not call for a different model, prompt, or tool list in Claude Managed Agents (beta). A developer looking for those three settings on the environment is looking in the wrong place. They belong to the agent definition, which stays the same under either option.